**Tracing how conversation text gets off the device**

An administrator who finds conversation text outside a device running Claude Desktop on third-party (3P) has a fixed set of paths to check. Some depend on a setting being on: telemetry to the organization's collector needs content capture, and user zip files need export. Others follow configuration: the inference provider, the search backend, allowed web access, sandbox network access, and connector calls under `toolPolicy` and user approvals. The rest are the administrator's own copies, Windows Error Reporting memory dumps, and loaded plugins' hooks and mods. Together these are the routes by which Chat content leaves.